**How can I stop Claude Code from starting at all when someone points it at an LLM gateway?**

In a managed settings file or MDM policy, set `allowedProviders` to `["anthropic"]`:

```json
{
  "allowedProviders": ["anthropic"]
}
```

This requires Claude Code v2.1.285 or later. With the key in place, Claude Code refuses to start any session that uses an LLM gateway.

Check the side effect before you roll it out: the same setting also refuses sessions that use a cloud provider such as Amazon Bedrock. If your only goal is keeping dynamic workflows off in gateway sessions, set `disableWorkflows` to `true` instead. Organizations that deliver managed settings from several places, such as a file and server-managed settings, should set the key in each one.